# How to write a request in the unified Claude experience

These steps apply to the unified Claude experience, where chat and Claude Cowork share one conversation. It is offered on Pro, Max, and Ultra plans, and on Team and Enterprise plans where **Chat and Cowork unified** is turned on.

1. **Open Claude and go to the message box.** Every request is typed there.
2. **State the outcome.** Say what you want to end up with, for instance "a one-page summary" or "a spreadsheet with a tab for each region."
3. **Name the format.** Tell Claude how to deliver the result. A Word document, a slide deck, and a message you can paste into Slack are all examples of formats.
4. **Point to the inputs.** Identify the files, links, or apps Claude should work from.

A request that covers all three details might read:

> Using the attached sales files, give me a one-page summary as a Word document.

## What you can leave out

You don't have to pick tools. Once you have described the result, Claude uses the tools the work calls for.

A step-by-step plan is also unnecessary. Claude works through a multi-step task on its own, which can mean searching the web, reading your files, running code, and assembling the results.

## Starting another request

You can have several tasks running at the same time, so a second request doesn't need to wait until the first one is finished.